**I passed `page=2` to the Claude usage report expecting the second page. Isn't `page` a number?**

It is a cursor. The Claude API's legacy `GET /v1/organizations/usage_report/messages` endpoint returns `has_more`, a boolean that says whether more results exist, and `next_page`, an opaque string. Pass the `next_page` value from the previous response as the `page` query parameter. When `has_more` is false, `next_page` is `null` and you have reached the end.

```bash
curl -G https://api.anthropic.com/v1/organizations/usage_report/messages \
    -H 'anthropic-version: 2026-10-21' \
    -H "Authorization: Bearer $ANTHROPIC_API_KEY" \
    -d 'starting_at=2025-08-01T00:00:00Z' \
    --data-urlencode "page=$NEXT_PAGE"
```

Here `$NEXT_PAGE` holds the cursor you received. New integrations should use `GET /v1/organizations/analytics/usage` instead of this legacy endpoint.